`DefaultAioHttpClient` gives the Anthropic Python SDK's async Claude API client an aiohttp backend in place of the default httpx2 backend. It is meant for high-concurrency async workloads. Using it means installing `anthropic[aiohttp]`, importing the class from `anthropic`, and passing an instance as the `http_client` argument of `AsyncAnthropic`.

```python
from anthropic import AsyncAnthropic, DefaultAioHttpClient

async with AsyncAnthropic(http_client=DefaultAioHttpClient()) as client:
    ...
```